**Questions and answers: MCP integrations at Bristol Myers Squibb**

These answers draw on Anthropic's case study of the pharmaceutical company Bristol Myers Squibb (BMS), titled "Speeding up new medicine discovery."

*What role do MCP integrations play at BMS?*
They are the means by which BMS connected internal data sources to Claude. The case study counted dozens of connected sources and said that thousands more were under consideration.

*How did developers benefit from them?*
BMS codified its design patterns and technical stack into Claude Code through Skills and MCP integrations. The case study credits this step with more consistent output and faster onboarding of developers.

*Was that approach meant only for developers?*
No. BMS was exploring how to extend the same model to scientists, manufacturing teams and sales representatives, with the aim of helping them ramp up faster and focus on higher-value work.

*What were teams outside the lab doing with Claude?*
Operations teams were beginning to query HR software and IT service management systems in plain language, and they did so without relying on engineering teams.

*What might the integrations support next?*
BMS was considering how it might apply Claude's most powerful available models to autonomous task work with a human in the loop. In that scenario an employee hands Claude a task, for example an HR or IT request that spans several systems. Claude then reasons through which internal systems to use and how to structure the work, drawing on the company's library of MCP integrations. The case study describes this as a possibility under consideration.